`GET /v1/compliance/apps/chats` with both a user filter and a project filter lists the chats in a classic project, the claude.ai project type that bundles chats. The endpoint is List chats in the Compliance API, available to Claude Enterprise organizations with the `read:compliance_user_data` scope.

```
GET /v1/compliance/apps/chats?user_ids[]={user_id}&project_ids[]={project_id}
```

The `project_ids[]` filter does not work alone: at least one `user_ids[]` value has to accompany it. User IDs are enumerated through List organization users.